Frank Corrao leads central equity quant research engineering at the investment firm Walleye Capital. He said that at higher effort settings, Claude Opus 5.5 "detected that the minute indexing in our own instructions was off by one and corrected for it, noting that this would cost it points with the grader. It was right, and no model we've tested had caught and acted on that before." Anthropic quoted him in an article dated November 12, 2026.